**Migration memo: carrying on-demand compaction from the Claude API to another platform**

To: backend team

Our support assistant uses on-demand compaction, the feature in which we send a conversation with `"compaction": {"type": "summarize"}` and get back a signed `compaction` block that stands in for the old messages. We run it on the Claude API today and are weighing a move. This memo covers what a move means for that feature.

**Availability.** Besides the Claude API, the feature is offered on Amazon Bedrock, Claude Platform on AWS, Microsoft Foundry, and Claude Models on Google Cloud in both its Anthropic managed and Google managed versions. Its status is beta on all of them, including the Claude API, so changing platforms does not take us out of beta.

**The Bedrock detail.** On Amazon Bedrock's `bedrock-runtime`, the feature is reached through the InvokeModel API, and the `compact-2026-09-04` beta travels in the request body. Our client currently sets the beta as a header, so that code needs a separate path if we choose `bedrock-runtime`.

**Every call site counts.** The beta is required on the summarization request and again on every later request that contains the signed block. When we port the client, we must audit the ordinary chat calls as well as the function that requests summaries.

**Serialization.** The block consists of `type`, a readable `content` summary and a `signature`. It has to be sent back exactly as the API returned it. Any adapter that we write for a new platform must pass all of it through without trimming the text or discarding the signature.